While reading through the Anthropic C# SDK, a developer at a travel booking company wants to know which calls in her team's code use the API's beta features and which use the stable ones. She also plans to contribute a public helper that works only with beta types and has to name it.

One prefix answers both questions. According to CLAUDE.md in `anthropics/anthropic-sdk-csharp`, the `Beta` prefix mirrors the split in the API. The `client.Beta.*` services and the `Anthropic.Models.Beta.*` namespaces are the beta surface, so code that uses them is working with that surface. The README's `client.Messages.Create(parameters)` call with `Anthropic.Models.Messages` carries no such prefix. Public helpers over beta-only types are named `Beta*`, so her helper's name starts with `Beta`, as `BetaMessageContentAggregator` does beside `MessageContentAggregator`.